**Why a restricted member can end up with unified Claude**

A Claude Enterprise member whose custom roles had Chat and Cowork unified or Code execution and file creation switched off can still receive unified Claude with its agentic capabilities. This happens once the organization passes its deprecation date for the separate chat and Cowork experience, where such a date exists. From then on, Chat in any one of the member's roles is enough, and three capabilities (Chat and Cowork unified, Cowork in the cloud, and Cowork) stop existing as separate toggles. Admins find the date in the email sent to them.